**My mod supports users on Claude Code before v2.1.323, so I'm wrapping `await next(e)` in a `Box` to avoid clobbering other mods' band drawings. Any gotchas with styling that Box?**

Yes. On those releases all mods shared one drawing in the band above the prompt, and putting the result of `await next(e)` among a `Box`'s children is the right way to keep later mods' drawings. The tree also has to remain valid, which restricts the props you can use. Neither that `Box` nor any `Box` enclosing it may have any of these:

- `width`, `height`, `minWidth`, `minHeight`
- `position`, `top`, `left`, `right`, `bottom`
- `display`, `overflow`

Check every ancestor `Box`, since the rule covers those as well as the direct parent.